`server_tool_use` followed by `advisor_tool_result` is the pair of blocks added to the assistant's content when the beta advisor tool (Claude Messages API) succeeds. The first records the executor model calling its advisor model, with `name: "advisor"` and an `id`. The second repeats that value in `tool_use_id` and carries the advice in `content`. This plaintext example is the form a Claude Opus 4.8 advisor returns:

```json
[
  {"type": "server_tool_use", "id": "srvtoolu_abc123", "name": "advisor", "input": {}},
  {"type": "advisor_tool_result", "tool_use_id": "srvtoolu_abc123",
   "content": {"type": "advisor_result", "text": "Close the input channel first..."}}
]
```